**An order of checks for a refused Okta JWT**

Finding out why Anthropic declined an Okta JWT takes a visit to the Claude Console, because the HTTP response reveals only status `401`, type `authentication_error` and the text `Authentication failed`. Open `https://platform.claude.com/keys/workload-identity?tab=history` and read the deny reason. That address is the authentication history page for Workload Identity Federation, the feature that exchanges external tokens for Claude API access tokens. Among problems on the Okta side, the one to suspect first is the most frequent: a mismatch in `issuer_url`, the Okta authorization server URL registered with Anthropic.